The recommended summarization instruction for applications that compact Claude Fable 5.1 conversations on the client side sets priorities on length. Six items must be complete even if the summary grows: problems and their handling, options considered, exact requests and constraints, current status, open matters, and hard-to-reconstruct details. Everything else stays concise. User statements remain close to the user's own words, whereas the model's explanations and reasoning can shrink to what they concluded or produced, provided nothing in the six items is dropped.